An elevator-pitch coach for a staffing agency's own recruiters is getting a fresh workspace. The developer reasons that the company's long-standing no-retention deal with Anthropic makes the waiting period after choosing a bucket irrelevant.

With Enterprise Frontier Safeguards (EFS), a beta offering on Claude Platform, that reasoning doesn't hold. Before the bucket selection takes effect, Sealed Safety Data (encrypted prompts, responses, and model reasoning) might go to Anthropic-managed storage, even when the organization has a Legacy Zero Data Retention (ZDR) arrangement and even from a new workspace. The developer should send only test requests with no sensitive data until 10 minutes after the first new object arrives under `slab/` or `safeguards-data/slab/` in the bucket.

The exception is narrow. It covers an existing workspace on **Legacy ZDR** that receives its first bucket. Until that selection takes effect, Anthropic retains no more of the workspace's data than on Legacy ZDR.